Whether an effort cap blocks ultracode, the mode in which Claude plans a workflow for each substantive task, depends on your Claude Code version. Before v2.1.284, a cap under `xhigh` kept it off, and enabling it in settings ran the session at `xhigh`. From v2.1.284 on, a cap like `maxEffortLevel` just reduces the effort level while ultracode stays on. The level itself is taken from `effortLevel`, `modelSettings`, and other effort sources, and the `ultracode` key leaves it alone.